# Architecture review minutes: a weekly multi-agent job on Amazon Bedrock

**Proposal under review.** A coordinator agent and two subagents, built with Claude Managed Agents (beta) on Amazon Bedrock, summarize the week's build failures. The code that manages them will be written in Java or C#.

**Item 1: the trigger.** The proposer asked how to start the job every week. The group chose Amazon EventBridge Scheduler, which can start Claude Managed Agents sessions on a schedule.

**Item 2: roles.** The draft gave each subagent its own IAM role through `execution_identity` and assumed that those roles would apply during the job. A reviewer corrected this. A session runs as the role in its agent's `execution_identity` unless the session names a different one, and subagents inside a coordinator's session run as that session's role. The permissions that the subagents' work needs must therefore be on the session's role.

**Item 3: the sandbox.** Built-in tools run in a sandbox selected per session, in the team's AWS account or on a team member's machine. Scheduled runs will use the account, where Amazon Bedrock AgentCore Runtime gives each session a container of its own.

**Item 4: language.** Resource paths vary by SDK. Java reaches sessions through `client.beta().bedrock().sessions()` and Go through `client.Beta.Bedrock.Sessions`, both with a Bedrock level. C# uses `client.Beta.Sessions` and PHP uses `$client->beta->sessions`, with no such level. Developers will read request fields from the Bedrock parameter types. For creating an agent, these are `com.anthropic.models.beta.bedrock.agents.BedrockAgentCreateParams` in Java, `Anthropic.Models.Beta.Bedrock.Agents.BedrockAgentCreateParams` in C# and `anthropic.BetaBedrockAgentNewParams` in Go.